Anthropic Interviewer is a qualitative interviewer powered by Claude. It conducted the interviews for the Anthropic Education Report "How people check Claude's work", dated 2026-09-10, and it did so under its standard consent flow. In those conversations it asked 129 Claude Academy participants what discernment, meaning attention to the accuracy and relevance of AI outputs, looked like when they worked with Claude. Participants answered with stories about recent work, including how they had vetted Claude's quality and accuracy.